**First time using `browser_toolset_20260801`. What comes back from the API when Claude wants to do something in the browser?**

You get a Messages API response with `stop_reason: "tool_use"` and one or more `tool_use` blocks in its content. Each block asks for one member tool, meaning one of the individual actions in the browser use toolset. The `name` field holds the member's name, and every block also carries `"toolset_name": "browser"`. A request to open a page looks like this:

```json
{
  "type": "tool_use",
  "id": "toolu_01NRLabsLyVHZPKxbKvkfSMn",
  "name": "navigate",
  "toolset_name": "browser",
  "input": { "url": "https://example.com/docs" }
}
```

A single response can hold several such blocks, for example `navigate` followed by `read_page`, so go through all of them instead of assuming there is one.